**Q: New to Claude Code. What command connects the Stripe MCP server for just me in one project, and what does it write to disk?**

Either command adds a local-scoped MCP (Model Context Protocol) server, private to you and loaded only in the current project. The first relies on local being the default scope, and the second names it explicitly.

```bash
claude mcp add --transport http stripe https://mcp.stripe.com

claude mcp add --transport http stripe --scope local https://mcp.stripe.com
```

Claude Code records the server in your current project's entry within `~/.claude.json`. If you run it from `/path/to/your/project`, the result is:

```json
{
  "projects": {
    "/path/to/your/project": {
      "mcpServers": {
        "stripe": {
          "type": "http",
          "url": "https://mcp.stripe.com"
        }
      }
    }
  }
}
```